**Paying $0.062 instead of $0.223 per retail conversation**

Claude Sonnet 5 handled a tau2-bench retail task for $0.062 USD rather than $0.223 USD once the harness stopped sending each turn's full history uncached, its shipped behavior. Accuracy looked slightly worse in the September 8, 2026 test, 76.0% against 79.2%, and no cached run beat an uncached one. Still, identical cached runs ranged from 85 to 93 of 114, so a difference below 4 tasks can't be resolved. The 72% saving came from prompt caching, with breakpoints on the system prompt and the latest message, as configured by the Claude API skill's `cost-optimize` command.